Planning the first year of a chess-commentary service, a solo developer wonders whether her brand-new account will stay at its initial capacity forever, and whether speed and monthly spending room must be negotiated separately.

New organizations on Claude Platform on AWS are placed on the Start tier. A usage tier is a fixed step that pairs a set of rate limits with a monthly spend cap, so climbing to a higher tier raises both at once. There are two ways up. One is automatic: an organization can move to a higher tier as it builds a history of paid AWS Marketplace invoices. The other is to ask, either with the **Request higher limits** form on the Claude Console **Rate limits** page, where the organization can use it, or through the Anthropic account representative or Anthropic support.